**Q: Our staff aren't developers and just want to use the Claude desktop app. Is there a way to have its requests go through our own AWS account?**

Yes, the option is called Claude Desktop on Amazon Bedrock. Employees work in the Claude desktop app, including Chat, Claude Cowork and Claude Code, and their requests run through Amazon Bedrock in the company's own AWS account.

Anthropic lists this among several ways to build with Claude and AWS, and it says customers can combine options as their needs change. To get started, Anthropic directs companies to contact their AWS or Anthropic account team.